# Worked Example: Collecting Scopes for a Zoom Webinar Scheduling App

A developer is building an app that schedules Zoom webinars, handles sign-ups, prepares polls and clears the panel when a line-up changes. To find the OAuth scopes (permission strings) for each call, she uses the granular scopes reference in the Zoom plugin from Anthropic's knowledge-work-plugins repository.

**The webinar itself.** Creating it calls for `webinar:write:webinar` and fetching it for `webinar:read:webinar`. Edits fall under `webinar:update:webinar`, and removal falls under `webinar:delete:webinar`.

**Registration.** The app shows the current form with List registration questions and changes it with Update registration questions. She notes that the first scope ends in the plural `questions` and the second in the singular `question`. Updating a registrant's status and performing batch registration each have a scope of their own.

**Polls.** Four endpoints cover creating, getting, updating and listing polls, and a fifth is "List past webinar poll results".

**Panelists.** "Remove all panelists" is listed under `webinar:delete:panelist`.

Her list of base scopes reads:

```
webinar:write:webinar
webinar:read:webinar
webinar:update:webinar
webinar:delete:webinar
webinar:read:list_registration_questions
webinar:update:registration_question
webinar:update:registrant_status
webinar:write:batch_registrants
webinar:write:poll
webinar:read:poll
webinar:update:poll
webinar:read:list_polls
webinar:read:list_past_polls
webinar:delete:panelist
```

Finally she checks the suffixed variants. The reference lists an `:admin` and a `:master` form for thirteen of these fourteen scopes, for example `webinar:delete:panelist:admin` and `webinar:delete:panelist:master`. The exception is past poll results, where `webinar:read:list_past_polls:admin` is listed but a `:master` form is not.